Using a file from the local machine as a generation input, written like `--image ./foo.jpg`, is a feature the QuickDesign CLI plans rather than one its roadmap lists as finished. The plan is for the tool to auto-upload such files to R2. The README roadmap places this work in v0.4 of @quickdesign/cli, a version that carries no completion mark.